**`access_denied` on a new app, even with invoices**

Someone who isn't on your list of test users opens the approval page of your unpublished Linked billing app, is refused, and returns to your app, which receives `access_denied`. Being invoiced by Anthropic for API usage doesn't prevent this. In the Claude Platform OAuth beta, invoiced billing removes the review but leaves the first stage intact: only named test users link, and their spend caps are required and limited to $50 USD a month. The Claude Console labels this stage **Testing**.